# Decision guide: picking a missing-data method in the clinical-trial-protocol skill

The clinical-trial-protocol skill in Anthropic's anthropics/life-sciences repository drafts protocol Section 9.4.10, Missing Data Handling, from its Step 4 file, `04-protocol-operations.md`. That file offers three primary approaches and says to choose among them by endpoint and design.

**Is the endpoint continuous and measured at multiple timepoints?** The skill points to MMRM, the Mixed Model for Repeated Measures. It includes all data, imputes nothing, and rests on the missing-at-random (MAR) assumption.

**Will missing values be filled in statistically?** Multiple imputation is the option here. The skill specifies MICE (multiple imputation by chained equations) or a similar method, 20-50 imputations, and results combined via Rubin's rules. MAR is assumed in this case too.

**Is LOCF the standard in the field?** LOCF, last observation carried forward, assumes that nothing changes after a participant drops out. The skill marks it as generally not recommended unless it is the field standard.

**Can the choice be defended?** Whichever method is selected, the protocol must include a rationale that justifies it from the expected patterns of missingness and from the literature.

**Are covariates missing as well as outcomes?** If only a few are missing, complete case analysis is acceptable. Multiple imputation is the alternative.

**Do participants leave the two arms differently?** The skill has the protocol compare time to discontinuation with Kaplan-Meier (KM) methods and the log-rank test, tabulate the reasons, and assess whether differential dropout suggests informative missingness.

Reporting then describes the patterns, gives n (%) missing, lists reasons by arm, and presents the sensitivity results and the impact on conclusions.